# Configuration review: two Claude Desktop `managedMcpServers` entries

A colleague proposes changes to the OAuth settings of two managed MCP servers in the MDM configuration for Claude Desktop.

## Entry A: Microsoft Entra ID with the OS identity broker

| Key | Proposed state |
| - | - |
| `oauth.authFlow` | `broker` |
| `oauth.clientId`, `oauth.tenantId` | set |
| `oauth.scope` | changed to a new value |

The plan also deletes the client's redirect URI at Entra ID.

**Review.** The keys are complete: `broker` needs `tenantId`, `clientId` and `scope`. Keep the redirect URI, because any device without the broker falls back to browser sign-in. Confirm the tenant type too, since only commercial and Microsoft 365 GCC tenants work with this setting, and GCC High and DoD tenants don't. Warn users before rollout: a new `oauth.scope`, like a new `url`, makes them sign in again.

## Entry B: own client, sign-in on another host

| Key | Proposed state |
| - | - |
| `oauth.clientId` | set |
| `oauth.authorizationUrl` | set, on a different host from `url` |
| `oauth.tokenUrl` | missing |
| `headersHelper` | supplies a header that the sign-in host requires |

**Review.** `oauth.authorizationUrl` names the authorization server only in combination with `oauth.tokenUrl`. The alternatives are a single `oauth.authorizationServer` entry or, for Entra ID, `oauth.tenantId` plus `oauth.scope`. With several `oauth.authorizationServer` entries, the discovered server must be one of them.

The header won't arrive. Claude Desktop 18.35363.0 or later restricts `headers` and `headersHelper` output to the scheme, host and port of `url`, even when `oauth` names another server. After a `401` or `403` from the other origin, `main.log` names what was left out. Move sign-in to the MCP server's origin, or have the sign-in host accept requests without that header.